**I turned on `event_deltas[]` and got an `event_start` with no text in it. What am I supposed to do with that?**

Treat it as the opening of a preview. In the Claude Managed Agents (beta) session event stream, `event_start` announces a buffered event, meaning the complete event that arrives later. Its `event` field carries only the previewed event's type and id (the id here is a placeholder):

```json
{
  "type": "event_start",
  "event": { "type": "agent.message", "id": "EVENT_ID" }
}
```

Zero or more `event_delta` events with the same event id follow, so don't count on receiving any. Normally the buffered event carrying that id concludes the preview. If the model request ends early through an error or interrupt, its terminal `span.model_request_end` closes the preview instead.